Last month Ingrid, who handles outreach for a small museum, taught Claude the museum's colors and fonts. The accent color has since changed, and she is scrolling through old chats trying to find where that setup lives so she can fix it and show it to the director.

She can stop searching the chats. What she made is a design system, and in Claude a design system is itself an artifact: a page that can be opened, edited and shared. It appears on the Artifacts page along with the rest of her work. Ingrid goes to the Artifacts page, opens the design system, changes the color value on the page and shares it with the director. Sharing with a whole organization would take an organization owner. Design systems are in beta on Pro, Max, Ultra, Team and Enterprise plans, with no access on Free.